**Q: As far as I can tell, the reviewer agent in the road trip planner has no tools at all. Is that deliberate?**

It is. In the road trip planner quickstart from `anthropics/claude-quickstarts`, the Opus reviewer that critiques the planner's draft stays tool-free. Its toolset is deny-by-default, and its prompt says the same thing:

```yaml
default_config: {enabled: false}
```

The quickstart's CLAUDE.md gives three reasons. The review must come from the draft alone. A poisoned draft must have no tool to reach. And the rail in the UI must not fill up with a second agent's curl calls. Keeping the reviewer without tools is listed as an invariant to preserve when editing the app.